**Self-test: four scenarios from a conference-planning app on the Claude API**

**1. An old service still ends its requests with a partial assistant message (a prefill) and works. A colleague says all Claude models must therefore accept it. Is that right?**

No. Models earlier than the 4.6 generation continue to support prefilled responses. Claude 4.6 and later models and Claude Mythos Preview dropped prefill on the last assistant turn. Advances in intelligence and instruction following mean that most use cases no longer require it.

**2. Talk proposals must be sorted into keynote, workshop or lightning talk on Claude Opus 4.6. Which mechanisms limit the answer to those labels?**

There are two. One is a tool whose enum field, a field restricted to listed values, holds the valid labels. The other is structured outputs, the feature that makes a response follow a given schema.

**3. After a move to Claude Opus 4.6, the venue-lookup tool fires far more than needed. The system prompt says "CRITICAL: You MUST use this tool when...". What should change?**

The tone. Claude Opus 4.6 and Claude Opus 4.5 are more responsive to system prompts than previous models, so wording written to cure undertriggering on tools or skills might now cause overtriggering. Plain phrasing, "Use this tool when...", fixes it.

**4. Organizers want a sponsor deck. Can Claude Opus 4.6 make one, and how should it be asked?**

Presentations, animations and visual documents are within reach of Claude 4.6 and later models, usually with usable output on the first try. This prompt aims for the best result:

```text
Create a professional presentation on [topic]. Include thoughtful design elements,
visual hierarchy, and engaging animations where appropriate.
```